**I counted six skills in the Proxy Mail QA plugin. Is that right, and what are they called?**

Six is correct. The Proxy Mail QA plugin in the Claude marketplace includes these skills:

- `account-email-audit`
- `age-and-region-testing`
- `auth-regression-pack`
- `email-delivery-troubleshooting`
- `marketing-email-testing`
- `mobile-sign-up-testing`

They cover, in the same order, auditing an app's account emails, testing age and country rules, repeatable checks of sign-up, reset and invitation links, diagnosing emails that don't arrive, testing marketing and offer emails, and testing sign-up in mobile apps. The plugin also includes one connector, Proxymail Qa.